Grafana Assistant, built by Grafana Labs on Claude, creates entire dashboards with multiple panels. It selects the visualizations, writes titles and descriptions, and handles panel placement, which are tasks that typically require significant time and expertise. Anthropic's case study on Grafana said that tasks like dashboard creation now happen in minutes through natural language conversations.